**Preparing a public Slack channel before Claude joins**

Admins can have access ready in a public Slack channel ahead of Claude's arrival. A channel Claude isn't in has no page in Claude Tag, so one must be created before bundles can be attached. Searching the **Channels** tab with two or more characters of the name surfaces the channel in the **Channels Claude isn't in** list. The configuration stays inactive until a person adds Claude to the channel from Slack itself. The option that creates the page, without making Claude a member, is **Add Claude here**.